**Q: How many S3 Inventory reports does the EFS storage template set up, and where do they land?**

There are four, and all of them arrive in the bucket that they describe. The setup file for customer-owned storage in Enterprise Frontier Safeguards (EFS, in beta) configures daily S3 Inventory reports for the `slab/` and `media/` prefixes. Amazon S3 delivers those under `inventory/` in the same bucket.

Two more reports cover the same prefixes under `safeguards-data/`, and they go under `safeguards-data/inventory/`. The bucket policy from the setup file lets Amazon S3 deliver the reports, and a lifecycle rule expires inventory reports after 14 days.